`kubectl exec` into the `worker` container copies a sandbox's `/workspace` files to a local archive during a restore of self-hosted Claude Managed Agents on Kubernetes:

```bash
SANDBOX=<sandbox-name>
kubectl -n cma exec "$SANDBOX" -c worker -- tar -C /workspace -cf - . > "$SANDBOX.tar"
```

This needs the sandbox's pod. If `kubectl` finds none, install `jq` and use it to build a temporary pod, `copy-workspace-$SANDBOX`, from the sandbox's pod template. That pod mounts the PersistentVolumeClaim `workspace-$SANDBOX` read-only. Run `tar` in it, then delete it.